A Claude limit reset, an occasional offer that restores usage on eligible plans, doesn't clear team-wide limits. Some Team plans have shared daily and weekly limits that apply to the whole team's total usage. When a limit reset is used on such a plan, it restores usage according to its type (five-hour, weekly or Fable), while the shared daily and weekly limits remain as they were.